**`_type()` in Claude Java SDK v3**

`_type()` returns the `com.anthropic.core.JsonValue` that holds a class's required one-value type. In v3 of the Claude Java SDK (API version `2026-10-21`), it is how you read that field on beta Managed Agents classes, because `type()` is gone.

```java
// Before
if (message.type().equals(BetaManagedAgentsAgentMessageEvent.Type.AGENT_MESSAGE)) {}

// After
if (message._type().equals(JsonValue.from("agent.message"))) {}
```

For telling the variants of a union apart, continue with its `is*()` and `as*()` methods and its visitor. None of those change.